**I already set up the Stripe connector so Claude can check our unpaid invoices. That means Claude Duet can pay for things now too, right?**

No, paying for purchases takes a different connection. The Stripe connector lets Claude work inside your Stripe account, which covers jobs like checking for unpaid invoices. Link, Stripe's digital wallet, is what lets Claude Duet pay for purchases you approve. The two are connected separately, and either one works without the other, so having the Stripe connector doesn't set up Link, and Link doesn't require the connector. To pay for purchases, connect Link from within Claude Duet, a research preview for Pro and Max plans in the US. A US payment method is required.